An oral historian has collected recorded conversations with older residents of a port town, some on audio and some on video, and the speakers use several different languages. He needs written versions that show who is talking and where in the recording each remark falls. Scriptivox, a plugin in the Claude marketplace, addresses each of these needs. According to its listing, Scriptivox turns recorded audio and video into accurate text in 119 languages, with speaker labels and timestamps. Speaker labels separate his questions from his subjects' answers, and timestamps tie the words to moments in the recording. The accuracy claim and the count of 119 languages come from the listing itself. The plugin also has a tool named get_supported_languages among those it lists.